**/org-planning and /people-report**

/org-planning and /people-report are two skills in the Human Resources plugin for Claude Cowork, and they do different jobs. /org-planning handles headcount planning, org design, and team structure optimization. /people-report generates reports, with four kinds available: headcount, attrition, diversity, or org health. Both touch headcount, but the first one plans it and the second one reports on it.